ZDR, short for zero data retention, is an arrangement that excludes Agent Skills. Skills are modular packages of instructions, metadata and optional scripts or templates that Claude uses when they are relevant. Two categories of Skill data fall outside ZDR: Skill definitions and execution data. Anthropic retains both under its standard data retention policy.